**Q: For large imports, how does tres-import-contacts work out which rows are new and which are updates?**

On imports of 50 or more rows, the tres-import-contacts skill in the TRES Finance plugin for Claude Code fetches the TRES address book with this GraphQL query:

```graphql
query AddressBook($limit: Int, $offset: Int) {
  customAccountNameLabel(limit: $limit, offset: $offset) {
    results {
      originalIdentifier
      labelValue
      tags
    }
    totalCount
  }
}
```

It paginates through all results 500 at a time and builds a lookup dictionary keyed by `originalIdentifier.lower()`. Addresses absent from the lookup are reported as new contacts, and existing addresses that will get a new name or tags are reported as updates. The breakdown is presented before the import proceeds, with a few old name → new name examples for you to sanity-check.